**Q: Does going through the Claude Platform on AWS give my team somewhere to build and test, or is it only API access?**

It includes more than API access. Claude Platform on AWS customers get the Claude Console, which is Anthropic's development environment for building and testing with Claude. According to Anthropic's May 11, 2026 announcement, the Console includes management for agents, skills, environments, vaults and observability tools, and the announcement adds "and more," so that list is not exhaustive. Console access comes alongside the native platform features on the Claude Platform on AWS, such as Claude Managed Agents for deploying agents at scale.